A travel-itinerary app built on Claude has a test script that wraps every call in a catch-all handler. When a request fails, the script writes a zero for that case and moves on, which keeps long runs from crashing. The developer later sees a dip in the average and cannot say whether the itineraries got worse or some calls simply failed.

In an eval runner for a Claude app, the code that sends each test input through the app and writes a result row, an API error belongs in the row as `status: error`, not as `grade: 0`. A zero grade says the app answered badly, while a failed call produced no answer to grade.

The behavior gets verified before the first paid full run. The developer induces an API error on purpose, opens the row the runner wrote, and confirms it shows `status: error` rather than `grade: 0`.